**Worked example: sizing a hybrid search for a Claude Managed Agent**

Suppose a custom tool for an agent on Claude Managed Agents should return ten precedent cases that match both the meaning and the wording of a query. The Python function `build_rank_fusion_pipeline`, from the MongoDB Atlas recipe in the Claude Cookbook (June 22, 2026), handles this with `$rankFusion`, which needs MongoDB 8.0 or later. Reciprocal rank fusion merges ranked lists by each document's rank.

```python
candidates = max(50, k * 10)
per_branch = max(k * 4, 20)

rank_fusion = {"$rankFusion": {"input": {"pipelines": {
    "vector": [{"$vectorSearch": {
        "index": vector_index, "path": "embedding", "queryVector": qvec,
        "numCandidates": candidates, "limit": per_branch,
        "filter": {"status": {"$in": list(status_in)}},
    }}],
    "lexical": [
        {"$search": {"index": search_index,
                     "text": {"query": query, "path": LEXICAL_PATHS}}},
        {"$limit": per_branch},
    ],
}}}}
```

With `k = 10`, the vector branch considers 100 candidates and each branch contributes up to 40 results. MongoDB runs both branches and fuses them in one server-side aggregation, and a following `{"$limit": k}` keeps ten. With `k = 3`, both floors apply: 50 candidates and 20 results per branch.

Compare the standalone `build_vector_pipeline`. Its `$vectorSearch` stage has the same keys and the same `status` filter, defaulting to decided statuses, but its `limit` is the final result count and `numCandidates` is `candidates or max(50, limit * 10)`. A call with `limit=8` considers 80 candidates, returns up to 8 documents and passes them through a `$project` stage.

Both hybrid branches count equally, each with weight 1. To favor semantic matches or lexical ones, add this key to the `$rankFusion` stage, replacing each `w` with that branch's weight:

```python
"combination": {"weights": {"vector": w, "lexical": w}}
```